**CloudTrail shows a source identity of `anthropic-efs-purge` on our bucket. We have no role with "purge" in its name, so which one is it?**

That is the media erasure role. Roles in an Enterprise Frontier Safeguards (EFS) customer-held bucket stack require an `sts:SourceIdentity` that states the purpose of the session, and the value doesn't always match the role's suffix:

- Ingest: `anthropic-efs-ingest`
- Read: `anthropic-efs-read`
- Media erasure: `anthropic-efs-purge`
- Verify: `anthropic-efs-verify`
- Maintenance: any of `anthropic-efs-maint-manifest`, `anthropic-efs-maint-rewrite`, `anthropic-efs-maint-reclaim` or `anthropic-efs-maint-backstop`

With CloudTrail data events turned on for the bucket, an event for a delete names both the role and its source identity. Lifecycle expiry doesn't appear in those events.